**Q: Does turning managed agents on or off for a Claude organization leave a record I can read through the API?**

Yes. The Compliance API's `GET /v1/compliance/activities` reports it in a `ClaudeOrganizationSettingsUpdated` activity. That activity's `updates` array lists changed settings, and a change to the organization's managed agents setting is a `ManagedAgentsEnabled` object with `type` `"managed_agents_enabled"`:

```json
{
  "type": "managed_agents_enabled",
  "previous_value": false,
  "current_value": true
}
```

`ManagedAgentsEnabled` is the schema name, while `"managed_agents_enabled"` is the string that the `type` field carries and defaults to. The `current_value` and `previous_value` fields are optional booleans or null, so check for a missing or null value before you report a switch from off to on.